**The `write` tool in `agent_toolset_20260401`**

The `write` tool belongs to the `agent_toolset_20260401` toolset of the beta Claude Managed Agents API. It writes the entire contents of a file, overwriting what was there. Its input payload is named `BetaManagedAgentsAgentToolset20260401WriteInput` and carries two string fields. `file_path` is the path of the file to write, and `content` holds the full file contents.

```json
{
  "file_path": "notes.txt",
  "content": "First line\nSecond line\n"
}
```